**Bedrock AgentCore Runtime in riv2025-long-horizon-coding-agent-demo**

The Bedrock AgentCore Runtime is where the agent executes in the archived anthropics/riv2025-long-horizon-coding-agent-demo repository. It runs an ARM64 Docker container in which `bedrock_entrypoint.py` leads to `claude_code.py`, and the onboarding guide's architecture diagram places `security.py`, `git_manager.py` and `github_integration` beneath that file. The container relies on Secrets Manager, SSM Parameters, ECR for its image, and CloudWatch Logs delivered through OTEL/ADOT, meaning OpenTelemetry and the AWS Distro for OpenTelemetry.